**The consolidated dataset in claude-for-manufacturing: purpose and structure**

The claude-for-manufacturing plugin, kept in the GitHub repository anthropics/claude-plugins-official, passes work between skills through handoff contracts, each of which fixes the shape that one skill emits and another consumes. The consolidated dataset contract, at contract version 6, describes the working file emitted by the `data-consolidate` skill. Every data-dependent skill consumes that file as its default source, though not its only one, and `custom-connector` uses it as its mapping target. The file serves step 2 of chain 1, RFQ to quote, and step 1 of chain 3, Morning plant pulse. The contract names tabs and columns so that a producer and a consumer cannot invent two different shapes.

The dataset is one queryable working file. Its v1 format is an Excel workbook with one tab per entity, but the writer is swappable; the shape is what the contract fixes. Any record type that `data-consolidate` pulled must have a tab. The contract records that a pulled input with no tab is how inventory went missing the first time the file was written.

Five entities, called anchors, carry the join: `parts` (keyed on part number), `production_work_orders` (production work order number), `sales_orders` (sales order number, one row per order line), `lots` (lot number) and `assets` (asset ID, one row per machine). Other inputs are entities too and are never folded onto an anchor. Their tabs include `inventory`, `purchase_orders`, `production_output`, `downtime_events`, `inspection_results`, `maintenance_work_orders`, `plan` and `ncrs`. Supplier is not an anchor; it is a join key that lives on `purchase_orders`.